# Architecture decision record: retrieval for a museum audio-guide script tool

**Context.** Editors select catalog entries in a web form and ask Claude to draft narration. The entries are known before the request is sent. They travel as `search_result` blocks, which wrap text with a `source` and a `title` so that statements can be traced to entries. Our account is on Microsoft Foundry.

**Option A: Managed Agents.** Rejected for three reasons.

1. *Platform.* Microsoft Foundry lists search results for the Messages API only, as do Amazon Bedrock, Amazon Bedrock (bedrock-runtime) and Claude Models on Google Cloud (Google managed). All four cover all models. The cloud platforms that do list search results in Managed Agents are Claude Platform on AWS and Claude Models on Google Cloud (Anthropic managed), so this option means moving.
2. *Placement.* Managed Agents doesn't accept the blocks in `user.message` events. We would need a tool call to deliver entries we already hold.
3. *Output.* Every block would have to include `citations`, with `enabled` set to `true`, and the `agent.message` events would nonetheless arrive without citations. Editors want to see them.

**Option B: Messages API.** Accepted. It allows search results directly in the user message, beside the editor's text instruction. Each entry is shaped like this:

```json
{
  "type": "search_result",
  "source": "https://example.com/catalog/bronze-bell",
  "title": "Bronze Bell",
  "content": [{ "type": "text", "text": "Cast in two parts and joined at the crown." }],
  "citations": { "enabled": true }
}
```

**Consequences.** All search results in a request must share one citation setting, or the request fails with an error. Photographs of objects can't go inside a search result, which supports text only.